**What you can leave off a model upgrade to-do list**

Preparing an agent for a newly released Claude model involves checking access, reviewing prompts, handling refusals and testing, but three items require no work on Claude Managed Agents (beta). The service looks after them itself, so you leave them alone when you switch models. They are the conversation history and the two parameters named `thinking` and `max_tokens`.